With test runs scheduled on three Claude models, the developer of a school-timetabling assistant realizes she has no idea what to look for in each set of results. Reading outputs and marking them "fine" seems too vague.

Agent Skills on Claude Platform, the instruction packages held in `SKILL.md`, come with a different testing question for each model family:

* **Claude Haiku**, the fast and economical one: does the Skill give enough guidance?
* **Claude Sonnet**, the balanced one: is the Skill clear and efficient?
* **Claude Opus**, the one with powerful reasoning: does the Skill avoid over-explaining?

She can use these as her review sheet. In the Haiku runs she looks for gaps in the timetabling rules, in the Sonnet runs for unclear or wasteful wording, and in the Opus runs for explanation that could be cut.